**Property reference for Common Room account research**

The account-research skill in the partner-built Common Room plugin describes the Organization (company record) properties that Claude can request and how each should be used.

**`leadScores`** returns `{scoreId, score, percentile}` for each configured score. The skill's reporting rule is to give the raw score or the percentile and never a label.

**`researchResults`** contains RoomieAI research answers. Each carries its `promptName`, and `isPrimaryPrompt` identifies the primary account summary.

**`topContacts`** lists up to 5 names and titles without scores. People who have left can still appear in it, so it serves as a quick "who's there" and as a check for departures. It is not the ranked contact list.

**`profiles`** holds the CRM records linked to the account.

**`cf_*`** fields are CRM and other custom fields, including owner, stage and ARR. Their IDs are found with objectType `CustomField`.

Questions map to these and other properties as follows:

| Question | What to request |
|---|---|
| "Who owns this account?" | `profiles` and the owner `cf_*` field |
| "Is this company a good fit?" | `about`, `employees`, `subIndustry`, `technologies`, `leadScores` |
| "What signals is this account showing?" | `leadScores`, `researchResults`, `surgingTopics`, `recentNews`, `recentJobOpenings` |
| "What does RoomieAI say about them?" | `researchResults` |
| "Find engineers at this account" | Contacts with `companyWebsite` `eq` the domain and a `title` filter |

For engineers or other people who are not in the workspace, the skill uses `ProspectorContact` with `companyDomain` and `title`.